Porting Claude Managed Agents credential code between SDK languages means adjusting capitalization. Go writes `MCPServerURL`, `AudTenant` and `Scope`. C# has `McpServerUrl`, with the same `AudTenant` and `Scope`. Java uses `mcpServerUrl` and `audTenant`, while PHP pairs `mcpServerURL` with `audTenant`. In the HTTP API's JSON, these are `mcp_server_url`, `aud_tenant` and `scope` on a `wag` credential, the vault credential for workload authorization grants, which are in beta by request on the Claude API.